**What do examples add to a Claude prompt?**

*Q: My instructions are already pretty detailed, honestly. Is it worth pasting sample outputs into the prompt too, or is that redundant?*

Samples do work of their own. The evaluation set in the Claude Cookbook's Retrieval Augmented Generation guide, published July 2, 2024 in the era of the Claude 3 models, credits examples in a prompt with three benefits. First, they reduce misinterpretation of your instructions. Second, they enforce a consistent structure and style in the responses. Third, they guide Claude toward the output you want. If responses to your detailed prompt sometimes read an instruction differently than you meant, or vary in layout from one call to the next, those are the problems that examples address.